# How an Organization Serves Claude Code Managed Settings

An organization delivers Claude Code managed settings to its members in one of two ways, and the choice between them is called the mode. The Claude API reports the mode, together with the order of RBAC Groups (role-based access control groups), through the endpoint Get Claude Code Managed Settings Configuration:

`GET /v1/organizations/claude_code/managed_settings/configuration`

This endpoint belongs to the Claude Code Managed Settings API. That API is in beta, and only Claude Enterprise organizations can use it.

In the response, `mode` is an object rather than a bare string. Its `type` holds one of two values, so the field reads either `{"type": "organization"}` or `{"type": "rbac_groups"}`.

**Organization mode.** With `type` equal to `organization`, all members get one common set of settings, the organization settings. Those are set in claude.ai.

**RBAC Groups mode.** With `type` equal to `rbac_groups`, a member's settings depend on group membership. A member can belong to several groups, so a ranking decides which one applies: the member receives the settings of the earliest group in `rbac_group_order` that includes them. Someone who belongs to none of the listed groups falls back to the default settings. If the organization has set no default, that person receives no settings at all.

The ranking is the response field `rbac_group_order`, an array of strings. Each string is the ID of an RBAC Group that has settings, and the array runs from highest precedence to lowest. It covers every such group, including groups that have been deleted, so an ID appearing in the array does not show that the group still exists.